**We mirror Claude Agent SDK sessions to S3, but new sessions still leave transcript files in our config directory. How do we stop that?**

Set `CLAUDE_CONFIG_DIR` in `options.env` to a new, private temp directory. In TypeScript, spread `process.env` into `env` too, because the `env` option replaces the subprocess environment.

```typescript
// store is your SessionStore; tempDir is a new, private temp directory
const options = {
  sessionStore: store,
  env: { ...process.env, CLAUDE_CONFIG_DIR: tempDir },
};
```

Only fresh sessions need this. A run resumed from the store already deletes its local copy.

Check authentication as well. If you sign in with a claude.ai login or an `apiKeyHelper` in your user `settings.json`, the run fails with `Not logged in` until you set a long-lived token or an API key in `env`, or copy your config files into the temp directory.